**Which documents come back in the end**

Omar supports a team of elevator mechanics and is testing a keyword lookup over service bulletins. He types a sentence that includes a rare part number and wants to predict which bulletins will be returned.

The answer lies in the last step of BM25 (Best Match 25), a popular algorithm for lexical, or exact-term, search in RAG (retrieval-augmented generation) systems. As the Claude Academy course "Building with the Claude API" explains, BM25 first breaks the query into terms, counts how often each appears across all documents, and weights rarer terms higher. In the final step, it returns the documents that contain more instances of the higher-weighted terms.

In Omar's sentence the part number is the rare term, so bulletins that contain it more often are the best matches. Bulletins that share only common words with his query score poorly.